Skimming a transcript, IT administrator Wen notices several assistant turns marked as unverified and starts drafting a message asking a developer why the conversation was altered.

The marks do not establish that. In transcripts from the Claude Compliance API endpoint `GET /v1/compliance/apps/sessions/local/{local_session_id}/messages`, the `provenance` field says where a turn's content came from. The type `client_asserted` marks assistant content that the client supplied as conversation history. Its `content` shows what the model received, but its authorship is not verified, and the type never appears on user-role messages. The type `synthetic_marker` marks a transcript marker that the endpoint generated, not content either party sent during the session.

Both types can result from normal request or client processing, not only from client modification. Wen can record those turns as supplied history of unverified authorship without concluding that anyone edited them.